A trade journalist covering enterprise technology is curious why an energy company would reach an AI model through its cloud provider. She wants to know what mattered most in that decision and whether anyone at the company explained it.

For AES, a global energy company that automated safety audits with Claude, Anthropic's case study says security was paramount. Running Claude on Google Cloud provided the enterprise-grade security that AES needed for its sensitive data. Dr. Marwan Sherri, Data Scientist at AES, described a practical effect on getting the project started: "Integrating Google Cloud with Claude made it easier to get approval to start API calls. Because it's already integrated and all security issues are addressed." The journalist can report that, by Sherri's account, the existing integration eased the approval step that came before the team could begin calling the model.